Farah works in finance at a software agency and has found new charges tied to the engineers' pull request automation. She assumed the company's Claude subscription covered them. Her plan is to switch off usage credits and end the activity that way.

Both assumptions are wrong for Claude Ship, the set of GitHub pull request tools that Anthropic announced in beta on November 23, 2026. Its agents are billed on tokens through usage credits, separately from the plan's included usage. Anthropic also warns that turning off usage credits doesn't stop an agent that's on. Farah should take the matter to the people who control the agents. An admin manages Code Review and PR Steward by repository in organization settings, and an Owner can turn off Claude Approvals.